Building an agent to clean up a museum's catalog files, a developer has sketched three abilities: splitting a job among helpers, collecting their results, and running shell commands. She starts handwriting a schema for each.

Only two need one. Anthropic's orchestration mode example for the Claude API (Python, `claude-opus-5-6`) defines the same three tools. `Workflow`, which runs subtasks as parallel agents, and `report_findings`, which returns a subagent's results as structured JSON, are custom tools, so each has a `name`, a `description` and an `input_schema`. The shell tool is Anthropic-defined and needs only a type and a name:

```python
BASH_TOOL = {"type": "bash_20250124", "name": "bash"}
```

Anthropic defines that tool, but her application executes it. In the example, commands run locally with no sandbox and with the launching process's permissions, which would include write access to her catalog if her account has it.